"I can't see it in the Console" has a specific explanation in the API reference of Anthropic's launch-your-agent skill. The Console shows just the workspace that is selected at the moment, while a newly created agent or other object sits in the workspace that owns the API key used to create it. If the two differ, the object exists but stays out of view. That placement rule holds for all objects in Claude Managed Agents, which is why the key's workspace is worth recording when the key is made.